**Q: I'm writing client-side validation for the custom headers on Claude API telemetry destinations. What count and size limits should I enforce?**

The `headers` map, which the Claude API sends with every delivery to your OpenTelemetry collector, has these limits on the beta endpoint `POST /v1/organizations/telemetry_destinations`:

- There can be at most 20 headers.
- Each name is at most 128 characters.
- Two names can't differ only in case, so `x-team` and `X-Team` can't both appear.
- Each value is printable ASCII, at most 4,096 characters.
- A value can't begin or end with a space.
- Names and values together are at most 16,384 bytes.

Check the combined size separately, since four values of 4,096 characters plus their names already exceed it. Reserved names such as `host` and `cookie` are rejected as well.